**My page is just a plain HTML file. How does Anthropic's webapp-testing skill approach that?**

For static HTML, the decision tree in the webapp-testing skill (anthropics/skills repository) starts with the file itself. Claude is told to read the HTML directly to identify selectors, the patterns that point to elements on the page, and then to write a Playwright script that uses them.

A fallback covers the case where reading the file fails or gives an incomplete result. The page is then treated as a dynamic web app, and the next question becomes whether a server is already running. The skill's `examples/` folder includes `static_html_automation.py`, which shows the use of file:// URLs for local HTML.